The founder of a trade show registration agent is estimating work: which protections come from passing options, and which need building?

For the browser toolset in the Claude Python and TypeScript SDKs (beta), six safety steps split evenly.

The SDK applies three, using the policies and callable you pass:
- A URL policy refuses every `navigate` URL the task doesn't need.
- Uploads and downloads are confined, or uploads stay off.
- `confirm` gates consequential members, the toolset actions with real effects.

Your driver (the code operating the browser) and your deployment supply the other three:
- The driver intercepts requests and checks each against the same URL rules.
- Egress policy on the container blocks what the driver can't see.
- The browser host runs in a dedicated container or VM for each session.

The first group still takes effort, since you write what the SDK enforces.